**Case study: mapping four workloads to EFS storage on Google Cloud**

A company has been approved as a platform for Enterprise Frontier Safeguards (EFS, in beta, called Preview by Google Cloud) on Claude models on Google Cloud (Google managed). It lists how it calls Claude for end customers and sorts each item. In EFS, a region is a group of endpoints, and each region used needs its own bucket.

- **Chat on the Global endpoint:** region `global`, bucket in `us-east4`.
- **A tool on the EU multi-region endpoint:** region `eu`, bucket in `europe-west4`.
- **A nightly batch prediction job:** not covered by EFS. Other EFS limits apply too, and Google publishes which models EFS covers.
- **A service that wants a regional endpoint:** on hold until the Anthropic account team has been asked.

Nothing uses the US multi-region endpoint, so no `us` bucket in `us-west3` is needed. The team saves this `main.tf` next to the `module` folder:

```hcl
module "anthropic_cms" {
  source           = "./module/cms-setup"
  project_id       = "BUCKET_PROJECT_ID"
  anthropic_org_id = "YOUR_ANTHROPIC_ORGANIZATION_ID"
  contents         = "records_transcripts_cases"

  buckets = {
    global = {
      name           = "YOUR_BUCKET_GLOBAL"
      location       = "us-east4"
      endpoint_group = "global"
    }
    eu = {
      name           = "YOUR_BUCKET_EU"
      location       = "europe-west4"
      endpoint_group = "eu"
    }
  }
}

output "anthropic_enrollment" { value = module.anthropic_cms.enrollment }
```

`project_id` names the project that holds the buckets, and the `anthropic_org_id` value comes from platform.claude.com/settings/organization. The `contents` line stays so that the team can review possible misuse. It means the buckets hold records (encrypted copies of prompts and responses), Safety Cases and readable text copies of flagged prompts and responses.

Both bucket names have to be globally unique, and the team settles them before applying because names and locations are fixed once set.